# Troubleshooting: Claude's Analysis Doesn't Match Your Results

These entries assume you are testing Claude on a dataset you already analyzed by hand, prompting it to repeat the analysis and comparing its output with your originals.

**Symptom: the figures are correct, but the big picture is missing.**
Such an evaluation can reveal that Claude matches your numbers while overlooking the overall patterns. Record this as a recurring pattern, adjust your prompt accordingly, and run the comparison again.

**Symptom: one important finding is absent.**
Point the prompt at the dimension that was skipped. In Claude Academy's example, program director Rio saw the AI find the link between attendance and job placement in last quarter's data yet miss an insight about a program combining housing assistance with job placement. Telling it to pay special attention to program type led it to catch the error, and Rio resolved to ask for program-type analysis in every future prompt.

**Symptom: repeated refinements still give wrong results.**
Treat this as a valid conclusion of the test. When several refinements fail to reach your known answers, the task is one you should not delegate to AI. Only an approach you have validated as correct is ready for confident use on new data.

**Symptom: you lack the data skills to spot gaps yourself.**
Approach the AI as you would a data analyst on your team. Bring your question or idea and ask what a solution could look like. AI's strength at coding makes it useful for jobs such as writing Excel formulas or reformatting messy data. Keep requesting clarifications and explanations so that you can follow each step and understand the final output.